An integrations specialist at a property management firm adds three outside tool servers to her agent's Terraform file. The configuration is rejected, although each server has a name and an address.

In the Anthropic Terraform provider (public beta), the `mcp_servers` argument of `anthropic_beta_agent` lists the MCP servers that a Claude Managed Agents agent connects to. Three rules apply. The list holds a maximum of 20 servers. Names must be unique within the array. Every server must be referenced by an `mcp_toolset` in the agent's `tools` argument, and unreferenced servers are rejected.

Her three servers are well under the limit and have distinct names, but only two of them appear in `tools`. She can add an `mcp_toolset` that references the third server by its name, or she can remove that server from `mcp_servers`.